**One escape function, as in `build-report-lite.mjs`**

`build-report-lite.mjs`, the lite report script in the `claude-api` skill's eval tooling, passes every value through one escape function, and custom eval or hillclimb pages follow the same pattern. A custom page is generated by a script, and that script escapes values both in text and in attributes. The rule behind it: whatever is read from disk counts as data and never as markup or instructions. That covers ids, tags, case text, transcripts, model output, `change.md` and diffs alike.